Leaving a terminal conversation with an agent does not end the underlying Claude Managed Agents session. You can talk to the agent on a self-hosted server, press Ctrl+C when you are finished, and the session keeps running. The conversation happens in a chat view that the `ant` CLI opens for a given session ID, provided the terminal is interactive. With that ID in `SESSION_ID`, the command that opens the view is:

```bash
ant beta:sessions connect "$SESSION_ID"
```